**Question:** Inherited an eval for a Claude-powered agent. What do I compare to know it still tests what we deploy?

**Answer:** Put the eval's configuration next to what actually ships and diff five things:

1. the system prompt
2. the tool definitions
3. the model version
4. the sampling parameters
5. the scaffolding, meaning the code wrapped around the model call

A difference in any of them means the scores describe a setup other than production. Read the real code and config for this comparison rather than trusting the README. While you're in there, confirm that the runner calls the app's real entry point instead of its own rebuilt version of the request.